Resources, expertise or timing can sometimes justify working on a project that isn't the best of the available options. A scientist finds out whether that is their situation by weighing their project against two related ones: which would matter most if every one succeeded, and which offers the best risk-adjusted impact. If their own project isn't the best option, they explain why they are pursuing it. These questions close Phase 5 (Comparative Assessment) of the Optimization Function Selection reference in Anthropic's bio-research plugin, under the scientific-problem-selection skill.